**Verifying a Claude Tag identity token**

Verification of a Claude Tag identity token, the signed JWT that Claude presents to systems connected through Federated agent access, consists of five checks: signature, issuer, audience, expiry and subject. Use a maintained JWT or OpenID Connect (OIDC) library for your language and confirm that all five happen. Most libraries test the issuer and audience only when you configure them to, and libraries don't perform the subject check for you.